`workspace_id` in a federation profile is how the `ant` CLI chooses a workspace for Workload Identity Federation (WIF). A profile is a named configuration file, and `ANTHROPIC_PROFILE` is set to its name. This route is needed because, without a profile, `ant` does not pass `ANTHROPIC_WORKSPACE_ID` into the token exchange. The field, as it appears in a profile called `staging-profile` with the other fields omitted here:

```json
{ "workspace_id": "wrkspc_..." }
```

```bash
export ANTHROPIC_PROFILE="staging-profile"
```